**Q: Did Claude Opus 4.1 go away together with Claude Opus 4? I'm working out when a forgotten nightly job would have started failing.**

They went separately, about seven weeks apart. Claude Opus 4 (`claude-opus-4-20250514`) was retired on Jun 15, 2026, the same day as Claude Sonnet 4 (`claude-sonnet-4-20250514`). Claude Opus 4.1 (`claude-opus-4-1-20250805`) followed on Aug 5, 2026. Match the model ID in your job's configuration to one of those dates.

The dates are for the Claude API, Claude Platform on AWS, Claude Models on Google Cloud (Anthropic managed) and Microsoft Foundry. A job running through Amazon Bedrock or Google-managed Google Cloud falls under that platform's own schedule. To revive a job that used either Opus model, the suggested replacement is `claude-opus-5-6` (Claude Opus 5.6).